While reviewing a client's ledger, an external auditor sees that the recorded value of tokens received in a swap was changed to match the value of the tokens given up. He wants to know why the adjustment ran in that direction and not the other.

The client used `tres-asc845-swap-reprice-skill`, part of the TRES Finance plugin for Claude Code. The skill implements equal-value exchange under ASC 845 (Nonmonetary Transactions). Its reasoning is that in a simultaneous swap, the fair value of the asset surrendered, called the outflow, is the best evidence of the fair value of the asset received, called the inflow. The outflow value therefore serves as the reference, and the skill reprices the inflow legs to match the outflow legs. Once both sides carry the same fiat total, the swap clearing account nets to zero.